# Two dials: permission mode and effort

The Python Agent SDK (`claude-agent-sdk`) defines two string-valued types that shape how an agent runs. One governs whether tools may execute, and the other guides how deeply Claude thinks.

**Permission.** `PermissionMode` is a `Literal` with exactly six members:

```python
PermissionMode = Literal[
    "default",
    "acceptEdits",
    "plan",
    "dontAsk",
    "bypassPermissions",
    "auto",
]
```

The fifth value deserves a warning. `"bypassPermissions"` removes most permission checks rather than every one, because some controls continue to apply in that mode, and it should be used with caution.

**Effort.** `EffortLevel` has five members, ordered here from least thinking to most:

- `"low"` thinks minimally and responds fastest.
- `"medium"` thinks a moderate amount.
- `"high"` reasons deeply.
- `"xhigh"` extends the reasoning further. On a model that doesn't support this level, it falls back to `"high"`.
- `"max"` applies maximum effort.

The types answer different questions, so a complaint usually points to one of them. When responses take too long and the task is simple, look at `EffortLevel`, where `"low"` is the fastest. When the trouble is tool calls being prompted for, refused or let through, look at `PermissionMode`. Both types appear on `AgentDefinition`, the dataclass for subagents defined in code, as the `effort` and `permissionMode` fields.